**No device push after adding a connector or plugin (Claude for Government)**

After saving a new connector or adding a plugin in the Claude for Government portal, an administrator has nothing to send out to members' devices. Connectors let Claude reach other services and plugins bundle skills and commands, and both arrive the same way. Delivery happens on the app's side, when Claude Desktop next checks for changes.